A chief information security officer with no legal training reads "effective February 1, 2026" with a small bracketed tag beside it and puts the date in his calendar as fixed.

Anthropic's aia-generation skill, in the ai-governance-legal plugin, is written to prevent this, since a CISO who doesn't know what `[verify]` means reads the date as fact. The skill has Claude read `## Who's using this` in `~/.claude/plugins/config/claude-for-legal/ai-governance-legal/CLAUDE.md`. If the Role is Non-lawyer and a date, deadline, phase-in, threshold or effective date is uncertain, meaning it would carry `[verify]` or `[verify-pinpoint]` inline, the assertion is replaced with wording such as "effective date: confirm with counsel" or "threshold: confirm with counsel". Lawyer-role users get the inline `[verify]` treatment, because they know what the tag means.